**An older Windows PC that stopped getting new Claude versions**

The front-desk computer at a small veterinary practice still shows an old Claude Desktop version, while the manager's newer laptop has moved on. The manager wonders whether the install is damaged.

The Windows version is the thing to check. Claude Desktop v3.1623.0 (2026-10-20) raised the minimum to Windows 10 version 2004 (build 19041). PCs on an older Windows keep the version of Claude they already have, which matches what she sees. The Microsoft Store version of Claude was unchanged by that release.

She looks up the PC's Windows build. If it is below 19041, the machine needs Windows 10 version 2004 or later to meet the minimum for v3.1623.0.